**Q: Our neighborhood group has its own pollution problem with a big company. Does the Lake Tahoe lead cable story offer anything we could copy?**

Anthropic's case study argues that it does. It calls the Tahoe Lead Removal Project's method a replicable framework for other communities: use Claude to synthesize historical documents, regulatory requirements and technical specifications. The case study's claim is that this preparation lets a grassroots group match corporate expertise and approach a company as an informed stakeholder with viable solutions rather than as an adversary making demands. The Tahoe group approached AT&T that way. Organizer Evan Dreyer's advice was short: "Instead of getting mad, get involved."